**CRUD for regions in Zoom Contact Center. Paths and operation IDs?**

The Contact Center API reference in the partner-built Zoom plugin for Claude gives two paths for this. On the collection, `/contact_center/regions`, GET lists regions (`ListRegions`) and POST creates a region (`CreateARegion`). On a single region, `/contact_center/regions/{regionId}`, GET reads it (`GetARegion`), PATCH updates it (`UpdateARegion`) and DELETE deletes it (`DeleteARegion`). Each of these operation IDs starts with a capital letter.

```
GET    /contact_center/regions
POST   /contact_center/regions
GET    /contact_center/regions/{regionId}
PATCH  /contact_center/regions/{regionId}
DELETE /contact_center/regions/{regionId}
```